# How to upload a plugin and install it for everyone from the Plugins & skills page

These steps are for an Owner of a Claude Team or Enterprise organization whose **Organization settings** show a **Plugins & skills** page with tabs such as **Inventory** and **Marketplaces**. The goal is to give every member a plugin zip in claude.ai and Cowork.

1. Open **Plugins & skills** in **Organization settings** and select **Add**.
2. Choose **Upload a plugin**, which takes a plugin zip. The same menu has **Upload a skill** and **Create a skill** for a single skill, **Create a plugin** for writing one in the browser, **Sync from GitHub** and **Sync from GitLab** for a plugin marketplace repository that holds your plugins, and **Add marketplace** for another source such as one of Anthropic's catalogs.
3. Find the plugin on the **Inventory** tab. It is private to your organization, and adding it here publishes it nowhere.
4. Open the menu at the end of the plugin's row and select **Default access**. This is the plugin's availability, the setting that controls how members get it.
5. Choose **Installed by default**. The other values are **Not available**, **Available to install** and **Required**. Your menu may read **Added by default** in place of **Installed by default**, and **Available** in place of **Available to install**; the meanings are the same.
6. Check whether the plugin includes a connector. Availability doesn't add bundled connectors, even for a plugin that is installed by default or required. An Owner adds the connector separately in **Organization settings > Connectors**, and each member then connects it with their own account.